**Q: How is "AI Fluency for Creative Work" organized? Is it theory to read through, or do I actually do something with it?**

You apply it as you go. The Claude Academy course "AI Fluency for Creative Work" builds in stages, and each stage adds a tool that you use on your own creative work. The opening lesson sets out the course's stance, which is to begin without AI and let analysis decide, and it has you record your starting position. The second lesson then brings in the first analytical tool, the Creative Value Lens. Later stages add further tools for deciding whether and how to use AI in your practice.